**One run of the Browser Toolset Quickstart, in order**

The following sequence traces a task through the `run` script of the Browser Toolset Quickstart, part of the anthropics/claude-quickstarts repository. The developer wants to watch the browser, so the command sets `HEADLESS` to `0`:

```bash
HEADLESS=0 python run.py "Open example.com and tell me the heading"
```

**Configuration.** Environment variables shape the run. `MODEL` names the model to run, `CHROME_PATH` picks a specific Chromium binary, and `HEADLESS=0` makes the browser visible.

**Building the driver.** The script constructs the example driver, the component that executes browser calls. With the browser visible, Chromium shows two tabs. One is its own blank start-up tab; the driver works in the other.

**Declaring the toolset.** The driver is passed in `tools`. Claude's browser toolset, `browser_toolset_20260801`, takes only one entry there, yet the model sees the individual actions, `navigate`, `read_page`, `left_click` and the rest, as tools of their own.

**Looping.** The script iterates over the Anthropic SDK's tool runner. The model calls a browser action, and the driver performs it in the browser. Each message from the model is printed on arrival, tool calls first and the final answer last.

**Closing.** When the loop ends, the driver is closed.

None of the script's steps is tied to the example driver, because `run` uses nothing but the SDK's abstract browser toolset. A different driver goes through the same four steps of being built, passed in `tools`, looped over with the tool runner and closed at the end of the loop.